To save setup time, a platform engineer at a game studio plans to let Claude's sessions deploy test builds into the same Google Cloud project that hosts the team's proxy. Claude Code's self-hosted Agent Proxy rules this out. Sessions' calls through a `gcp_access_token` entry run as the proxy's own Google Cloud identity, so that identity needs firm limits.

It must not be able to deploy code in a project that has the proxy, its service account, its secrets, a runner, or the orchestrator. It also must not be able to run code or commands as itself, as the orchestrator, or as any identity with access to the proxy's secrets or to a proxy, runner, or orchestrator disk. Impersonating those identities is ruled out too. The engineer grants only what sessions' calls need and keeps deploy rights out of that project.